The short text that /help shows for a plugin's slash command in Claude Code is written by the plugin author in the command's frontmatter, the settings at the head of the file. For the example command in example-plugin (repository anthropics/claude-plugins-official), that text is "An example slash command that demonstrates command frontmatter options (legacy format)". The field that carries it is named `description`, and the plugin's reference defines it as "Short description shown in /help".